**Our requests are governed by Inference hooks. One of them stopped with `schema_enforcement_failed`, and the MCP tool we expected never ran. Why?**

A mismatched strict tool call can produce that outcome. In the Claude API, a tool marked `strict: true` has its inputs held to its JSON Schema, yet a call can still miss the schema or name a client tool that the request doesn't include. When Inference hooks govern the request, such a call can cause the response to stop with `schema_enforcement_failed` in place of running server tools or MCP tools. Handle it as you would any response with that stop reason: discard it, and don't execute the tool calls it contains.